Imagine that an amount billed for Claude usage looks unclear to the person reviewing costs for a Google Cloud project. If that usage came from Claude Models on Google Cloud (Anthropic managed), the fact that Anthropic operates the API doesn't make Anthropic Support the contact, since its area is Claude itself: models, API errors, and rate limits. Billing for this offering is Google Cloud's responsibility, so the reviewer should raise the question with Google Cloud Support.